After one merge, a film-subtitling studio had a new agent and a scheduled deployment. After the next, unrelated merge, it had two of each. The logs revealed that the first job's final push had failed unnoticed.

The studio uses `ant apply`, the `ant` CLI command (1.30.0 or later) that creates and updates Claude API resources from files. It manages only what is in `claude-lock.json`, the lockfile that maps each file to its resource ID. When a CI run's updated lockfile never lands on the default branch, the following run has no record of the new resources and creates them again, scheduled deployments included.

The symptom differs if the first run also updated an existing resource: then the next run refuses to apply instead of duplicating. Either way, each job has to get its lockfile commit onto the default branch. On GitHub, rules blocking direct pushes cause this failure.